High-volume production automation combined with AI assistant workflows calls for a division of labor in a Zoom integration: the core actions stay in the APIs, and MCP (Model Context Protocol) exposes curated tool surfaces. The Zoom plugin in Anthropic's knowledge-work-plugins repository recommends this split in its "APIs vs MCP Routing" guide, which routes such systems to two skills at once, `zoom-rest-api` and `zoom-mcp`.